Which SDK client can sign a request to Claude in Amazon Bedrock with AWS SigV4? The standard client cannot, because on the `bedrock-mantle` endpoint it authenticates with a bearer token and nothing else. Signing calls for the Bedrock Mantle client of the language in use. Go code calls `bedrock.NewMantleClient()`, Rust uses `bedrock_mantle::Client`, and Java attaches `BedrockMantleBackend`. C# has `AnthropicBedrockMantleClient`, PHP has `MantleClient`, and Ruby has `Anthropic::BedrockMantleClient`. Python and TypeScript share one class name, `AnthropicBedrockMantle`, shown here in Python:

```python
from anthropic import AnthropicBedrockMantle

client = AnthropicBedrockMantle(aws_region="us-east-1")
```